Two former colleagues compare notes on the ip-legal plugin from Anthropic's claude-for-legal repository. One now works at a firm and keeps a separate folder for each client. The other is counsel inside a company, has never seen such folders and wonders whether her setup is incomplete.

Nothing is missing. The folders are matter workspaces, which separate one client's context from another's, and they are off by default. In-house users run at practice level only, working from the practice profile without an active matter. Workspaces turn on in one of two ways. They are enabled at cold-start, the interview that writes the practice profile, for private-practice users. They can also be enabled by editing the `## Matter workspaces` section of the practice-level file:

```
~/.claude/plugins/config/claude-for-legal/ip-legal/CLAUDE.md
```

Her colleague at the firm has workspaces because he serves many clients in private practice.